The Uphome Control connector is one of the three components of the UpHome Control plugin for Claude, alongside the "control" skill and the /project-health command. It connects to ai.up.homes. The plugin that contains it is read-only and lets UpHome customers in the European Union ask Claude about the buildings, apartments and controllers that they manage in UpHome Admin.